# Worked example: pricing a 12-second Seedance 2.0 R2V clip

Suppose a UGC segment's script fits in 12 seconds and will be generated with Seedance 2.0 Reference-to-Video (`seedance-2.0-r2v`) through the QuickDesign CLI. The guidance here comes from the QuickDesign skill in the quickdesign plugin of anthropics/claude-plugins-community.

**Setting the parameters.** The model accepts integer durations from 4 to 15 seconds, plus `auto`, with no rounding to 5, 10 or 15. The segment is therefore set to 12, the tightest fit. Of the three resolutions (`480p`, `720p`, `1080p`), the skill picks `1080p` for UGC: `720p` costs meaningfully less but renders faces softly. The aspect ratio can be any of `9:16`, `16:9`, `1:1`, `4:3`, `3:4` or `21:9`.

**Checking live facts.** The first command below computes the exact cost, and the second prints the model's registry entry.

```bash
quickdesign cost seedance-2.0-r2v -d 12 -r 1080p
quickdesign video models | jq '.data[] | select(.slug=="seedance-2.0-r2v")'
```

**The expected figure.** The registry's formula is `per_second × duration`. In the skill's example at 1080p, that is 12s × 21cr/s = 252cr.

**The figure that sometimes appears instead.** When the registry cache is cold, the current BFF runtime occasionally falls back to a legacy formula, `(duration/5) × 200`, which gives 480cr for the same 12 seconds. The skill calls this a known BFF bug and says it is not a CLI bug.

**Verifying the job.** To see which formula applied, read the job's actual `token_cost` and compare it with the registry computation:

```bash
quickdesign video status seedance <reqId>
```